Halting rules, monitoring tests with their clinical decision points, and grounds for a temporary pause (such as the type and quantity of adverse events, with the pause's length if applicable) all define when a trial's intervention stops. A protocol also needs to say what data are gathered at that moment and how administration may restart or a rechallenge may occur. The NIH/FDA template in Anthropic's anthropics/healthcare repository, used by the clinical-trial-protocol skill, collects these items in Section 7.1 Discontinuation of Study Intervention.